**Q: Belt and braces: is there any harm in sending both beta headers when I list or update memory stores in Claude Managed Agents? Surely an extra one just gets ignored.**

It isn't ignored. A memory store request that carries `managed-agents-2026-04-01` together with `agent-memory-2026-07-22` fails with a 400. Memory stores, the collections of small text documents that persist across agent sessions, are in public beta under `agent-memory-2026-07-22`, and that header belongs on these requests alone.

With the SDK you add nothing yourself, because it sets the memory header on every `client.beta.memory_stores.*` call (the Python spelling). Remove any code that also adds the Managed Agents header there. Keep it for session calls, though: attaching a store to a session still uses `managed-agents-2026-04-01`.